`"type": "url"` in a `document` block's `source` tells the Claude Messages API that the PDF is given by its address, which goes in the `url` field. Adding `"citations": {"enabled": True}` makes the PDF citable, and a `text` block after the document carries the question. A Python SDK request:

```python
import anthropic

client = anthropic.Anthropic()

response = client.messages.create(
    model="claude-opus-5-6",
    max_tokens=1024,
    messages=[
        {
            "role": "user",
            "content": [
                {
                    "type": "document",
                    "source": {
                        "type": "url",
                        "url": "https://assets.anthropic.com/m/1cd9d098ac3e6467/original/Claude-3-Model-Card-October-Addendum.pdf",
                    },
                    "citations": {"enabled": True},
                },
                {"type": "text", "text": "Summarize this document."},
            ],
        }
    ],
)
print(response)
```